**Using Claude Code's advisor when flag fetching is off**

Setting `DISABLE_TELEMETRY`, or another variable that stops Claude Code from fetching feature flags, leaves a session without the flag that the deprecated advisor tool (a second model Claude consults mid-task) depends on. Claude Platform on AWS and Claude Models on Google Cloud (Anthropic managed) are exempt from this dependency. On the Anthropic API, one environment variable lets the advisor run with no fetched flag: `CLAUDE_CODE_ENABLE_DEPRECATED_ADVISOR=1`, available from Claude Code v2.1.353.